At a software company, Priya's agent classifies each support ticket, searches the knowledge base, sets priority, routes it to a team, drafts a response and marks it complete. Old articles and drafts swell the history, and she asks whether discarding them midway would harm the work.

The Claude Cookbook tutorial of November 24, 2025 calls ticket processing a perfect use case for SDK-based automatic context compaction, which replaces history with a summary past a token threshold. It gives four reasons:

- Each ticket workflow is largely independent.
- Completion summaries are needed, not full tool results.
- Natural compaction points exist after several tickets are completed.
- The workflow is iterative and sequential.

Priya sets `compaction_control` in the Anthropic Python SDK (0.74.1 or later). Ticket IDs, priorities and outcomes are retained; full article and draft text is lost. With Opus 4.6, server-side compaction is recommended.